A platform engineer evaluating a migration process reads about two successful trial ports and spots a hole: did either one test what happens when agents are really forbidden from compiling and builds are costly?

Anthropic's Claude Code Migration Kit ran a third test for that reason. According to its run notes, Run 3 (C → Rust, forced expensive-referee path, 2026-06-11) was meant to exercise the two paths that Runs 1–2 had dissolved away: deny rules firing for real, and the Step 4 survey build. It was also meant to live-test the fixes made after Run 2.

The setup reused earlier work. Run 3 used the same repository as Run 2 and kept the Step 1–2 artifacts: the rulebook with all its amendments, the inventory, and the depmap (dependency map). The translated target files were deleted to reopen the work queue.